`previous_message_id` normally accompanies new messages, but after `pause_turn` it goes with none. On a Claude message thread (Messages API beta, header `message-threads-2026-08-12`), set it to the paused response's `id` and send an empty list:

```json
{
  "thread": {"type": "continue", "previous_message_id": "<paused response id>"},
  "messages": []
}
```

The snippet shows only the two relevant fields. Hold back any new `user` message while the turn is paused. Should the request return a 404, replay the full conversation in a new create request with the paused response included.